Enterprise Frontier Safeguards (EFS) on Amazon Bedrock goes live only once you connect your own Amazon S3 bucket. Bedrock can already display EFS as `enabled` before that connection exists, so the status alone does not show that EFS is active. The bucket connection is the step that counts. EFS on Bedrock is in beta, and setup runs through AWS.